**Q: I'm building alerting for failed workflow runs in Claude Managed Agents. What failure categories can come back?**

When a dynamic workflow run (beta) ends with `result.type: "error"` on `workflow_run.status_ended`, `result.error.type` gives the category:

| Value | Meaning |
|---|---|
| `timeout_error` | The run's lifetime passed |
| `program_error` | The workflow failed |
| `thread_limit_error` | The run went over its thread limit |
| `unknown_error` | The server couldn't continue the run, the run went over one of the server's further limits on a workflow, or the session terminated on an unrecoverable error |

Don't write this as a closed enum. New values can be added, so route an unrecognized one to a generic failure path. `result.type` will still be `"error"` in that case.